**I've just been handed our ZDR rollout for customers. What are the steps, in order?**

For a platform on Claude Platform offering zero data retention (ZDR) to its own customers ("end customers") on the models the eligibility check covers, the sequence is:

1. Check your end customers against Anthropic's eligibility criteria. One way is to match them against Anthropic's eligibility list, which you do on your own systems.
2. Separate the traffic of eligible end customers from your other traffic.
3. Once you have created user profiles for your end customers, mark the eligible ones.

Marking depends on user profiles, since each end customer you mark needs one. Finish these steps before offering an end customer ZDR on those models, unless Anthropic gave you a later date for a specific model.